Hannah, who manages a veterinary clinic's front desk, wrote a prompt for Claude to draft appointment reminders. She pasted in a sample booking and a sample reminder as loose paragraphs among her instructions, and now even she has trouble telling where the instructions end and the sample begins.

Examples in a Claude prompt, meaning sample input/output pairs, should always be structured with XML tags. XML tags are labels in angle brackets placed around a piece of text. Wrapping the example input in `<sample_input>` and the example response in `<ideal_output>` makes it clear to Claude what each part represents:

```
<sample_input>
Biscuit, dog, vaccination, Tuesday 3 pm
</sample_input>
<ideal_output>
Reminder: Biscuit's vaccination is on Tuesday at 3 pm.
</ideal_output>
```

Hannah repeats the same pair of tags around every further example she adds to the prompt.